A backend developer at a media company uses Claude through Google Cloud (Anthropic managed). She wants to remove a Managed Agents session left over from a demo, and she has been trying to work out which header should carry her project and workspace.

In the Google Cloud (Anthropic managed) example for the beta Delete Session endpoint, neither goes in a header. Both the project and the workspace ID are segments of the URL path:

```bash
curl https://claude.googleapis.com/v1/projects/$ANTHROPIC_GOOGLE_CLOUD_PROJECT/locations/global/workspaces/$ANTHROPIC_GOOGLE_CLOUD_WORKSPACE_ID/invoke/v1/sessions/$SESSION_ID \
    -X DELETE \
    -H 'anthropic-version: 2026-10-21' \
    -H 'anthropic-beta: managed-agents-2026-04-01' \
    -H "Authorization: Bearer $(gcloud auth application-default print-access-token)"
```

The host is `claude.googleapis.com`, the location segment is `global`, and the route `/v1/sessions/$SESSION_ID` follows `invoke` at the end. She fills in her project, workspace ID and session ID, and the `DELETE` request permanently removes that session.